An outcome of `"ask"` alone does not tell you whether a fixed rule or the server's judgment paused a tool call in the Claude Managed Agents beta. The policy responsible is named on the same event. A pause from the fixed rule shows `{"type": "always_ask"}`, and an unchecked `"allow"` shows `{"type": "always_allow"}`. A server-evaluated call shows type `"auto"` plus an inner `evaluated_permission` whose `type` duplicates the event's top-level result, so either place can be read. All of these forms appear in the event's `evaluation` object.